A subtitle-translation service splits its work between Claude Platform on AWS and Claude Models on Google Cloud (Anthropic managed). Its team keeps a spreadsheet that matches timestamps to film distributors, trying to work out afterward which customer caused which request.

User profiles replace that spreadsheet. Each distributor gets a profile, and the profile's ID travels with the request. Both of these platforms expect the ID in the same place, the `anthropic-user-profile-id` header:

```
anthropic-user-profile-id: uprof_011CZkZCu8hGbp5mYRQgUmz9
```

With an SDK, the team doesn't write the header by hand. It passes the ID in the SDK's user profile argument, which sets the header. The rule doesn't carry over to Amazon Bedrock, which doesn't read that header and takes the ID in the request body.